Even a finding of "no gaps" is supposed to end up in a saved, dated document when Claude checks a regulation against a company's privacy policy and practice. Getting to that document takes five steps in order: the regulation is scoped, its requirements are extracted, those requirements are diffed against the current state, the gaps are prioritized, and a remediation plan is written. This sequence is the workflow of the reg-gap-analysis skill, which ships in the privacy-legal plugin of Anthropic's claude-for-legal GitHub repository.